# Model names in Claude Code usage telemetry

Claude Code's usage telemetry in Claude Desktop on third-party (3P) identifies the model with either a placeholder word or the name of the Claude model. For the ID `acme/claude-opus-4-6`, for example, the name sent is `claude-opus-4-6`. Two kinds of data can instead carry the model ID exactly as you entered it: usage metrics for your organization's own reports, and usage telemetry from versions before Claude Desktop 20.24353.0. In those, the AWS account ID in an Amazon Bedrock ARN is masked, which requires Claude Desktop 18.19841.1 or later.